**Q: Which MCP capabilities does SEP-2577 deprecate?**

Four of them: three on the client side and one on the server side. Capabilities are the flags that Model Context Protocol (MCP) clients and servers declare to say which features they support. SEP-2577, the MCP proposal created on 2026-04-14, marks these as deprecated:

- `ClientCapabilities.roots`, the client capability for listing roots
- `ClientCapabilities.sampling`, the client capability for LLM sampling
- `ClientCapabilities.tasks.requests.sampling`, the task-augmented sampling sub-capability
- `ServerCapabilities.logging`, the server capability for log messages

The third entry is easy to overlook because it is nested under `tasks`. All four remain in the schema during the deprecation period, and capability negotiation works as it did before. For authoritative requirements, consult the current MCP specification, since the SEP is preserved as a historical record.